Priya runs IT for an architecture firm on the Team plan. Months ago she settled which apps belong on the firm's access list, and now several designers have installed Claude Duet for Mac. She assumes she has to rebuild the list for the new app.

She doesn't. An organization's App access list also applies to Claude Duet, so the existing list carries over. The one exception is a member sharing their screen on a call, where the App access list doesn't apply. Priya should tell the designers about that gap.

Computer use, the feature that lets Claude see, click, and type in allowed apps, is in beta and off by default. On Team and Enterprise plans an Owner must turn it on for the organization first. Claude Duet for Mac is available on Enterprise plans only in the private beta.